A product lead at a small software company keeps her team's work in Linear, but she spends much of her day talking things through with Claude. She would rather describe what she wants in ordinary sentences than switch back and forth between two windows.

The Linear connector addresses this. It is listed in the Claude marketplace on claude.com under the name Linear, with the short description "Manage issues, projects & team workflows in Linear". The listing says that the connector lets users manage issues, projects and team workflows in Linear with natural language, which means plain written requests.

To get it, she opens the listing at claude.com/marketplace/plugins/linear-connector and chooses the "Add to Claude" option, which opens in a new tab.